Kwame administers Claude access for a university research lab. During thesis season he wants one student group's project to run under a different traffic ceiling, and he wants to undo the change when the season ends.

Set Workspace Rate Limits in the Claude API covers both steps, because it sets or clears rate-limit overrides for one rate-limit group in a workspace:

```
POST /v1/organizations/workspaces/{workspace_id}/rate_limits/{rate_limit_id}
```

The path carries two IDs, `workspace_id` and `rate_limit_id`. A call applies to one rate-limit group, so changing overrides for several groups takes several calls. Kwame uses this `POST` to set the override now and uses the same `POST` later to clear it. To see the workspace's rate limits at any point, he can call List Workspace Rate Limits:

```
GET /v1/organizations/workspaces/{workspace_id}/rate_limits
```